**Choosing when to name a Claude Code session**

A Claude Code session can receive its name before, during, or after the work. When the task is known up front, launch with `claude -n auth-refactor`. When the conversation is already underway, type `/rename auth-refactor`, after which the prompt bar shows the name as well. For a session being browsed in the session picker, which `/resume` or `claude --resume` opens, highlight its row and press `Ctrl+R`.